# Comparing Three XMemo Skills: checkpoint, distill-session, and handoff-work

The XMemo plugin for Claude, a memory plugin in the Claude marketplace, has three skills that carry work forward. They differ in what they produce and in the situations they address.

| Skill | What it does | When it applies |
|---|---|---|
| checkpoint | Saves one verified XMemo working checkpoint for the current project, replacing the previous one | So the next session or agent can continue from an exact next action |
| distill-session | Turns an important Claude conversation or work session into concise, retrieval-ready XMemo outcomes | Summarizing key points, preserving decisions and rationale, extracting TODOs |
| handoff-work | Prepares or receives an XMemo handoff | Switching agents or transferring unfinished work |

The checkpoint skill is organized around a project. Because each new checkpoint replaces the one before it, its focus is the current position of the work and the action that comes next.

By contrast, distill-session starts from a conversation or work session. Its output is what that session produced, such as the main points, the decisions and the reasons behind them, and the tasks left to do.

A transfer between parties is the job of handoff-work. The parties can be two Claude sessions or compatible AI agents, and the plugin's description names Claude, Codex, GitHub Copilot, and Kiro as examples. The skill covers both sides of the exchange, preparing a handoff as well as receiving one.